**One dictionary entry per in-progress reply**

While a Claude Managed Agents (beta) reply is still being generated, a Python application holds its partial form as a snapshot shaped like an `agent.message`. Snapshots live in a map that the developer owns, keyed by event ID and typed `dict[str, BetaManagedAgentsAgentMessageEvent]`. Each one lasts until the buffered `agent.message` takes its place. The function that merges a new `event_start` or `event_delta` with the prior snapshot is `accumulate_managed_agents_event(previous_snapshot, event)`.

```python
previews: dict[str, BetaManagedAgentsAgentMessageEvent] = {}

# for an event_start there is no prior snapshot
snapshot = accumulate_managed_agents_event(None, event)
if snapshot is not None:
    previews[event.event.id] = snapshot
```